**Questions about OpenTelemetry spans for Message Batches on the Claude API**

*Why are there more `anthropic.messages.create` spans than requests in my batch?*
The API can process a batch request more than once, and a request can have several spans as a result, each in a separate trace. To collect the attempts for one request, group by `anthropic.message.batch.id`, which is the batch's ID, and `anthropic.message.batch.request.custom_id`, which is the request's `custom_id`.

*Why might some requests have no span?*
Large batches can send many spans. When the destination can't keep up, the API drops batch request spans ahead of the spans for other requests.

*A span has the status `ERROR`. Did the request fail?*
Not necessarily. If an attempt fails and the API retries it, that attempt's span can be `ERROR` while a later attempt succeeds. Look up the `custom_id` in the batch's results, which label entries with it and give each request's outcome.

*I use Full content, so why does a trace have no reply?*
Only the trace for the attempt that produces the result has the reply and the content on tool spans. Other attempts' traces lack them.

*Can one batch skip these spans?*
Yes. Include a `traceparent` header with the sampled flag off on the request that creates the batch, for example `traceparent: 00-4bf92f3577b34da6a3ce929d0e0e4736-00f067aa0ba902b7-00`. With the Anthropic SDK, the flag follows your sampler.